**Managing organization webhooks with a federation token in Terraform**

Organization webhooks add a requirement when the Anthropic Terraform provider authenticates with a federation token scoped only to `org:admin`: the workspace that the token is tied to has to be your organization's default workspace. The `workspace_id` argument in the provider block can't pin that workspace. It comes from the federation rule or, for a rule covering more than one or all workspaces, from the profile file. By contrast, a login that holds only `org:admin` has no workspace tie at all.